**If I drop the Entra step for our AKS pods, can I keep the Entra issuer I already registered in the Claude Console?**

That issuer record won't serve the direct route. Dropping the step is supported: a pod on Azure Kubernetes Service (AKS) can use Workload Identity Federation (WIF) with Kubernetes and present its Kubernetes-projected service account token to Anthropic with no Microsoft Entra exchange in between. The projected token is signed by the AKS cluster's OpenID Connect (OIDC) issuer, though, so the federation issuer Anthropic needs is that cluster issuer, not your Entra tenant. The choice comes down to two setups. Register the tenant and the pod performs two hops via Entra Workload Identity. Register the cluster's OIDC issuer and the pod sends its projected token directly.